**`outputFormat` / `output_format` (Claude Agent SDK)**

`outputFormat` configures structured outputs in the TypeScript version of the Claude Agent SDK, and `output_format` does the same job in the Python version. The option sets the structured output schema for the agent. It is an optional field of the options object, which is `Options` in TypeScript and `ClaudeAgentOptions` in Python, and it is supplied when the session starts.